The MCP connector launched as a beta feature of the Claude API on May 22, 2025. It allowed a developer to connect to remote MCP servers directly from the Messages API. It was one of several betas released that day, together with the Files API, the code execution tool and interleaved thinking.